**Why did Solvely pick Claude over other models for tutoring?**

Language capabilities were the initial reason, according to Anthropic's case study of Solvely.ai. Dr. Nick Yuan, Solvely's co-founder and AI Lead, compared his experience of the models this way: "When you talk to some other models, it's rigorous but feels more like a chatbot. Claude feels very personalized—like you're actually talking to someone." Yuan said this communication style is especially important for social science and humanities tutoring, because those questions require helping students understand concepts "in a more humanized way." Solvely discovered Claude's coding abilities later, as its platform evolved.